Workflows and agents are the two architectural approaches that developers often have to choose between when building AI-powered applications with the Claude API. A workflow is a predefined series of calls to Claude aimed at a known problem. An agent gives Claude a set of basic tools and expects it to formulate a plan for using them. Each approach has distinct advantages and trade-offs, which make the two suitable for different scenarios.